**A typo in a mode name and a `400` with no code**

A misspelled mode name makes the `type` unknown, so the beta Claude Tag API (Claude Enterprise organizations) rejects the `reply_mode` with `400`. Omitting `type` or sending a bare string has the same result, whether the target is a Slack channel or a workspace.

```json
{"settings": {"reply_mode": "automatic"}}
```

The body above is refused, because the valid form is `{"type": "automatic"}`. Expect no `error_code` on the refusal, except when the request set the channel up as well, which yields `slack_channel_set_up_settings_refused`.